The initialization flow of Zoom Meeting SDK Web Component View runs in four steps, as laid out in the partner-built Zoom plugin's Component View skill. The client is created once, not on every render. The code then gets the container element, awaits `client.init()` and awaits `client.join()`, with try/catch handling errors.

```javascript
const client = ZoomMtgEmbedded.createClient();

async function joinMeeting() {
  try {
    const meetingSDKElement = document.getElementById('meetingSDKElement');
    await client.init({
      zoomAppRoot: meetingSDKElement,
      language: 'en-US',
    });
    await client.join({
      signature: signature,
      sdkKey: sdkKey,
      meetingNumber: meetingNumber,
      userName: userName,
      password: password,
      userEmail: userEmail,
    });
  } catch (error) {
    console.error('Failed to join:', error);
  }
}
```